A bakery-ordering assistant in Sydney is busiest at breakfast, but its developer's hourly Claude chart puts the peak in the evening and skips several hours altogether.

Both oddities follow from how the Usage and Cost Analytics API on Claude Platform (beta) builds time buckets, the fixed periods that results are split into. Buckets are in UTC, so the chart has to convert each row's `starting_at` and `ending_at` to local time. The `time_bucket_width` parameter offers three widths: `1m` for a minute, `1h` for an hour, and `1d` for a day.

Missing hours have two possible causes. A bucket with no usage or cost produces no row, which explains quiet nights. A recent bucket may also be empty because its data hasn't arrived, so plotting it as zero can mislead. Requests need the `anthropic-beta: analytics-usage-cost-2026-08-24` and `anthropic-version` headers.